The NIH/FDA clinical trial protocol template, bundled with the clinical-trial-protocol skill in Anthropic's anthropics/healthcare repository, addresses record access in Section 10.1.9. As part of participating in an NIH-sponsored or NIH-affiliated study, each site will permit authorized representatives of the NIH, the sponsor and regulatory agencies to examine clinical records. Copying is allowed only when applicable law permits it. The stated purposes are quality assurance reviews, audits, and evaluation of the study's safety, progress and data validity. Protocol authors are also told to describe who will have access to records.